# Security Briefing: What a Claude Office Add-in Export Contains

**Subject.** Exports made by the scripts in the `claude-for-msft-365-install` plugin, part of Anthropic's anthropics/financial-services repository, which copy the Claude Office add-in's local browser storage.

**Sensitive contents.** Every export holds conversation text. It also holds the add-in's sign-in credentials, since they live in the same local storage the scripts copy. Connector tokens are a separate matter: they sit in the `claude-mcp-gateways` database, which has its own folder on macOS and lives inside the `.indexeddb.leveldb` folder on Windows. Removing the local storage folder from an export therefore leaves some credentials behind. A rebuilt machine signs in again regardless.

**The Windows exception.** A Windows export is organised by signed-in Office account and then by website, with one folder that is not Claude-only. localStorage on Windows is a single LevelDB per profile shared by every origin, and it cannot be filtered to one add-in, so the whole `Local Storage` folder is copied. It can include whatever other add-ins and sites keep there, their credentials among them. The scripts print its size on every run, even the preview with no arguments. Where a data policy does not permit it, delete `Local Storage` from the export; the rest is Claude's data alone.

**Handling.** Treat the export folder as a secret. The scripts apply no permissions, so privacy depends entirely on the destination. Keep it somewhere only the people who need it can read, not in a shared location. By default, a folder created directly under `C:\` is readable by every user of that PC, and a new folder directly in a macOS home folder is readable by every local account, which is why the macOS example command, `(umask 077; ./scripts/export-addin-data.sh --out ~/claude-export)`, runs under `umask 077`. An existing folder retains its current permissions.